# Lab exercise: rewriting a comment-thread schema for programmatic tool calling

A forum tool takes a comment whose replies are themselves comments. The task is to make it callable through programmatic tool calling, the Claude API feature in which Claude's code invokes tools from the code execution container (tool version `code_execution_20260120` or later).

**Starting point.** The `replies` items refer back to the root schema.

```json
{
  "name": "post_thread",
  "description": "Post a comment with nested replies.",
  "input_schema": {
    "type": "object",
    "properties": {
      "text": { "type": "string" },
      "replies": { "type": "array", "items": { "$ref": "#" } }
    }
  },
  "allowed_callers": ["code_execution_20260120"]
}
```

**Part 1: predict the outcome.** The request is rejected with a `400 invalid_request_error` whose message contains `Circular $ref detected`. The cause is the combination of a reference cycle and a code execution version in `allowed_callers`. With direct tool calling, this schema is accepted unchanged.

**Part 2: break the cycle.** Swap the recursive part for a plain object and explain its shape in words.

```json
"replies": {
  "type": "array",
  "items": {
    "type": "object",
    "description": "A reply with the same fields as a comment: text and replies."
  }
}
```

**Part 3: try the other rewrite.** Unroll the recursion instead. Write out a fixed number of levels by hand, for example comment, reply and reply to a reply, and use the `description` of the innermost level to cover any deeper nesting.

**Part 4: keep the schema untouched.** If the recursive definition has to stay, make `post_thread` direct-only by deleting `allowed_callers` or writing `["direct"]`. The tool then cannot be called from code, but the restriction stops there: other tools in the request remain free to use programmatic calling.